**Q: Once HyperFrames makes its edits, I assume I'm limited to asking Claude for changes. No hands-on timeline?**

That assumption is mistaken. HeyGen's Claude marketplace listing for HyperFrames, its video editing connector, describes two ways to keep working after the agents have edited your footage. One is to stay with Claude: you view the edits and continue iterating on them through Claude. The other is manual. You open HyperFrames' studio and fine-tune the individual elements and the timeline yourself. An editor who wants direct control of the timeline therefore has it in the studio, and someone who prefers to keep refining the video through Claude can do that instead.